Declaring a memory (a text document inside a memory store) with the Anthropic Terraform provider takes three pieces of information: the text, the store that holds it and its location in that store. These map to `content`, `memory_store_id` and `path`, the required arguments of `anthropic_beta_memory`. Extra beta header values (`betas`) and an update condition (`precondition`) can be left out. The store can be referenced through an `anthropic_beta_memory_store` resource, as the documentation's example does:

```terraform
memory_store_id = anthropic_beta_memory_store.example_beta_memory_store.id
```